**Q: I pasted a prompt into the box at the bottom of agent view in Claude Code and it collapsed to `[Pasted text #N]`. Any way to see the actual text?**

Paste the same text a second time. That box is the dispatch input, where you describe a task for a new background session. Claude Code v2.1.207 changed it so that pasting identical text again expands the collapsed `[Pasted text #N]` placeholder instead of adding a second placeholder.

Another display change arrived in v2.1.207: a background session that was named by accepting a plan began showing that name on its row. Agent view opens with `claude agents` and is in research preview, so the interface may change as the feature evolves.